**Compaction or a subagent? Both seem to keep junk out of my agent's context.**

Look at where the bulk originates in your Claude API workload.

If results pile up gradually across a long loop, reach for context editing or compaction, both of which work server-side. If the bulk comes from one self-contained step, such as scanning many log files to locate a single error, delegate that step to a subagent, a separate model run that absorbs the intermediate material. The subagent can optionally use a cheaper model.

Before delegating, ask what the deciding model has to see. When it needs those intermediates in order to judge well, a subagent is the wrong tool, since the point of the pattern is to keep that material out of its context.